The invention-intake skill in Anthropic's ip-legal plugin (claude-for-legal repository) notes that § 101 is a US standard. It says the European Patent Office's "technical effect" test (Art. 52 EPC) is materially more permissive for software and AI inventions than US § 101 post-*Alice*, and that the Japanese (JPO) and Chinese (CNIPA) offices apply different standards. An invention screening 🔴 under *Alice* may be eligible there. When the practice profile, the plugin's record of the user's IP practice, includes non-US jurisdictions, Claude warns against declining on US § 101 alone if EP/JP/CN filings are planned.